`ctx`, as returned when a Go application starts an OpenTelemetry span, is what places an Anthropic Go SDK call under that span. The application starts the span, defers `span.End()`, and passes this returned context to the SDK method. In the example the tracer is named `my-service` and the span is named `summarize_issues`:

```go
ctx, span := otel.Tracer("my-service").Start(ctx, "summarize_issues")
defer span.End()

message, err := client.Messages.New(ctx, params)
```